'GitHub Assistant' is an example Claude Managed Agents agent that connects to GitHub's MCP (Model Context Protocol) server through the beta API of the Claude PHP SDK, version 1.0.0 or later. It uses model `claude-opus-5-6`, declares a server called `github` at `https://api.githubcopilot.com/mcp/`, and includes an MCP toolset for that server among its tools. The definition carries no auth, since credentials are stored in a vault that a session attaches.

```php
use Anthropic\Beta\Agents\BetaManagedAgentsMCPToolsetParams;
use Anthropic\Beta\Agents\BetaManagedAgentsURLMCPServerParams;

$agent = $client->beta->agents->create(
    name: 'GitHub Assistant',
    model: 'claude-opus-5-6',
    mcpServers: [
        BetaManagedAgentsURLMCPServerParams::with(
            name: 'github',
            url: 'https://api.githubcopilot.com/mcp/',
        ),
    ],
    tools: [
        BetaManagedAgentsMCPToolsetParams::with(mcpServerName: 'github'),
    ],
);
```